Dynamic workflow text is not exposed by any stream or endpoint of the Claude API. In Claude Managed Agents (beta), a dynamic workflow is the plan an agent writes to divide a workflow run into phases and threads. The session's events describe the run, but none of them carries the workflow itself. The one way to obtain it is to ask the agent that wrote it, in the same session, and the agent's answer is a paid turn. Anyone making that request on a user's behalf should say so and get approval first, unless an approval already given covers it.